An operations analyst at a clinic-scheduling startup knows a colleague's work email but not their internal account number, and she wants to put a meeting on that colleague's Zoom calendar from a script.

Step 3 of the Zoom plugin's "User and Meeting Creation Chain" creates a meeting for a specific user with `POST https://api.zoom.us/v2/users/{userId}/meetings`. The `userId` in the path may be either a user ID or an email, so her colleague's address works. The request carries a JSON body with seven fields: `topic`, `type`, `start_time`, `duration`, `timezone`, `agenda` and `settings`, the last being an object of meeting options. It is sent with these headers, where `accessToken` is an OAuth token:

```javascript
headers: {
  'Authorization': `Bearer ${accessToken}`,
  'Content-Type': 'application/json'
}
```

The plugin wraps the call in a function named `createMeetingForUser(userId, meetingInfo, accessToken)`.